On Monday morning a brand analyst at a hotel chain learns that his company's brand numbers shifted over the past month. His manager asks three questions: what caused the shift, where it came from, and whether rival chains are pulling ahead.

Bluefish, a plugin in the Claude marketplace that brings Bluefish data into Claude for AI marketing decisions, claims to address each one. According to its listing, users can see in Claude why their brand's visibility, favorability and accuracy moved. They can also see which sources drove the change and where competitors are gaining.

Those claims line up with the manager's questions. The explanation of movement across the three measures speaks to the cause, the sources show where it came from, and the view of competitor gains covers the rivals. The analyst adds the plugin through "Add to Claude" at claude.com/marketplace/plugins/bluefish.